**Q: Can I really roll back a bad deploy just by asking Claude, if I've got the CircleCI connector set up?**

Yes. The CircleCI connector for Claude names two examples of requests you can make without leaving your conversation: checking the latest pipeline status for a project, and rolling back a deployment. A typical exchange might start with "What's the latest pipeline status for this project?" and, if the news is bad, continue with a request to roll the deployment back. The connector's tool list includes `rollback_deploy_component`, and managing releases and rollbacks is among the jobs that the CircleCI MCP Server, the remote server behind the connector, is described as covering.